Two Claude Fable 5 agents can differ in what they owe the user during a task. The first only describes routine progress, and the summaries that the model writes itself usually cover that well enough. The second must hand over a drafted message or answer the user directly, in exact wording, before the task is over. An application built around the second kind of agent should add a tool that displays its input verbatim, named `send_to_user`.